**Q: I've built a few agents, and my worry with summarizing history is quality loss. What survived compaction in Anthropic's ticket demo?**

The state needed to keep working survived. In the November 24, 2025 Claude Cookbook demo of SDK-based compaction (the `compaction_control` parameter in the Anthropic Python SDK, 0.74.1 or later, which replaces history with a summary), the summaries retained:

- the tickets processed, with their IDs
- the categories and priorities assigned
- the teams each ticket was routed to
- overall progress status

One summary entry recorded TICKET-2 as category billing, priority high, team billing-team, status resolved. Workflow quality was preserved in that run: all five tickets were still properly classified, prioritized, routed and answered. On Opus 4.6, the recommendation is server-side compaction instead.